# Pre-install checklist: identity for the MCP tunnels setup component

Before you install the Helm chart for MCP tunnels on Claude Platform (research preview), compare your federation rule with what the setup component will present. The setup component is a Job on Helm and the `setup` service on Compose. It gains access to the Tunnels API by exchanging an OIDC JWT through that rule.

- [ ] **The exchange can succeed.** It fails for the same reasons as any Workload Identity Federation exchange: subject, audience, issuer, JWKS or lifetime.
- [ ] **The audience strings agree.** Out of the box the chart uses `api.anthropic.com`, without a scheme. A rule whose audience is `https://api.anthropic.com` needs `api.wif.audience` set to that same value.
- [ ] **The rule's scope includes `workspace:manage_tunnels`.** Without it, the exchange can succeed and the Tunnels API still answers `403`.
- [ ] **The rule's service account is a member of the tunnel's workspace.** Missing membership produces that same `403` after a good exchange.

## If the install fails anyway

Helm runs the setup component as a pre-install hook Job, and a failed Job stays in the cluster so you can read what happened:

```bash
kubectl logs job/mcp-tunnel-setup -n mcp-tunnel
```

Fix the cause, then clean up before the next attempt. Hook resources fall outside what Helm manages, so the Job needs its own delete command:

```bash
helm uninstall mcp-tunnel -n mcp-tunnel
kubectl -n mcp-tunnel delete job mcp-tunnel-setup
```